An HTTP 403 response is one possible result when a Claude Enterprise organization tries to add a User to an RBAC Group through the Claude API. The beta Add RBAC Group Member endpoint can return the general HTTP errors like any method, so the response body deserves a check. In `error.details.error_code`, the one specific code that this endpoint lists for status 403 is `sandbox_egress_restricted`.